# Code review: telemetry block for the Claude apps gateway

This proposed `gateway.yaml` change lists two collectors for Claude Code telemetry. The gateway runs with `HTTPS_PROXY` and with proxy-only egress turned on.

```yaml
telemetry:
  forward_to:
    - url: https://otlp.vendor.example.com/v1/metrics
      headers:
        api-key: ${VENDOR_API_KEY}
    - url: http://127.0.0.1:4318
```

The same change adds this to the gateway's environment:

```
NO_PROXY=otel-collector.internal.example.com
```

**Vendor URL.** Drop `/v1/metrics`. The gateway adds the signal path on its own, so the entry should read `url: https://otlp.vendor.example.com`. The `headers` map is fine, and so is omitting the optional `metrics`, `logs`, and `traces` switches, which leaves the entry on metrics only.

**Loopback URL.** As written, the gateway won't boot. Destinations must use `https://`, and the lone exception, a collector on the gateway's own loopback interface, depends on `CLAUDE_GATEWAY_ALLOW_LOOPBACK=1` in the gateway's environment. `http://[::1]:4318` fails at boot in the same way. Rewriting the host as `localhost` only postpones the failure: validation passes, and then the guard against server-side request forgery rejects every export with `ECONNREFUSED_SSRF`. Add the variable.

**`NO_PROXY`.** Remove this line. Any entry at all in `NO_PROXY` keeps proxy-only egress off, which undoes a mode this deployment has turned on. If the internal collector becomes a destination, allow it in the proxy.

The revised block:

```yaml
telemetry:
  forward_to:
    - url: https://otlp.vendor.example.com
      headers:
        api-key: ${VENDOR_API_KEY}
    - url: http://127.0.0.1:4318   # needs CLAUDE_GATEWAY_ALLOW_LOOPBACK=1
```